"Set up my Leadfeeder brief" is the phrase that new users of the Leadfeeder plugin for Claude are told to type first. It runs a 30-second readiness check, which is the job of the plugin's Getting Started skill. After the check, users describe what they want, such as a brief on today's website visitors, and Claude picks the right skill.